**Checking project role holders before placing an EFS bucket**

Before you choose a Google Cloud project for customer-owned storage under Enterprise Frontier Safeguards (EFS, in beta), look at who holds its roles. An Owner or Editor can alter or remove the objects in the bucket. A Viewer can download objects from all of the project's buckets, and some of those downloads are readable: the files that lack sealing are Transcripts and Safety Case files. Several Anthropic organizations should use the same project only when that level of access is acceptable to you.